**Critical Issues section of the Deck Check Report**

Critical Issues, in the Deck Check Report template of Anthropic's ib-check-deck skill (Pitch Agent plugin, anthropics/financial-services), has two subsections. Number Consistency entries name the issue and slides, list the value on each slide and recommend an action. Data-Narrative Alignment entries quote the claim, state the contradiction shown by the data and recommend an action.

```markdown
### Number Consistency
1. **[Issue name]** (Slides X, Y)
   - Slide X: [value]
   - Slide Y: [value]
   - Action: [recommendation]

### Data-Narrative Alignment
1. **[Issue name]** (Slides X, Y)
   - Claim: "[quoted text]"
   - Data shows: [contradiction]
   - Action: [recommendation]
```